The calibration prep template of the `performance-review` skill, from Anthropic's human-resources plugin, is a document a manager prepares for a calibration group, and it has six sections. Team Overview is a table of employee, role, level, tenure, proposed rating and notes. It is followed by Rating Distribution, Calibration Discussion Points, Promotion Candidates and Compensation Actions. The final section, Manager Notes, holds context the group should know, such as team changes, org shifts and project impacts.